Someone raising the thinking depth of Claude Opus 5.6 might look for the setting next to `"type": "adaptive"`, but the Claude API Python SDK keeps it in a separate argument. The choice runs upward from `low` through `medium`, `high` and `xhigh` to `max`, and the chosen level is passed under `effort` in `output_config`.

```python
response = client.messages.create(
    model="claude-opus-5-6",
    max_tokens=16000,
    thinking={"type": "adaptive", "display": "summarized"},
    output_config={"effort": "xhigh"},
    messages=[{"role": "user", "content": "Plan a database migration."}],
)
```